**Three weeks until the bar and I'm behind on everything. Will the claude-for-legal study plan still try to get me through every subject in full?**

No. At less than four weeks out, the study-plan skill in Anthropic's claude-for-legal Law Student plugin uses cram mode, and it tells Claude to flag the tradeoff to you: the plan "prioritizes high-yield topics over full coverage. You will leave gaps." It applies 80/20 prioritization. The MBE subjects that the skill says historically appear most, namely Civ Pro, Evidence, Con Law and Contracts, receive the largest share of your time, while narrower subjects get minimum viable coverage. The skill cautions that this rests on past frequency, and a high-yield subject is not guaranteed to be tested.